`agents.get` authorizes `GET /v1/agents/{agent_id}/versions`, the route for reading an agent's versions on Claude Models on Google Cloud (Anthropic managed). All three predefined Google Cloud IAM roles include it: `roles/claude.admin`, `roles/claude.user` and `roles/claude.viewer`. The permissions for writing agents are held more narrowly. `agents.create` authorizes `POST /v1/agents`, `agents.update` authorizes `POST /v1/agents/{agent_id}`, and both come only with the Admin and User roles.